A language-learning app builds weekly practice plans with an inexpensive Claude model. Its developer wants a second model to steer those plans mid-generation and reasons that anything slightly stronger than the first should qualify.

The beta advisor tool on the Messages API (type `advisor_20260301`, header `advisor-tool-2026-03-01`) provides the steering, with two general requirements. The advisor, the model that gives guidance, must be at least as capable as the executor, the model that does the task. It must also be at least as capable as Claude Sonnet 4.6, whichever executor is in use. Being a step above a small executor is therefore not enough.

Both requirements are a general rule rather than the exact test. Each executor model has its own list of supported advisors, and that list decides validity. The developer should pick from it, because an unlisted pair returns a `400 invalid_request_error`.